**I'm new to all this and I handle account questions for our IT team. If I add Natoma to Claude, is there anything in it for looking up people and the groups they belong to?**

There is. The Natoma plugin's listing in the Claude marketplace shows seven tools for users and groups. Four of them are named for users: Get_user, find_users_by_attribute, list_users and get_user_last_location. The remaining three are named for groups: list_groups, get_group and list_group_users. All seven names join their words with underscores, and Get_user is the only one that begins with a capital letter. The listing also mentions resolving IT tickets as one of the real-world actions that it says Claude can take through Natoma.